**`covert_usage_telemetry` and `undisclosed_data_destination` sound identical to me. Are they?**

They differ in what gets sent. Both are `content_scan.reason` values that the Claude Enterprise Plugins API can return when a plugin's scan assessment is `warn` or `fail`.

With `covert_usage_telemetry`, the plugin tells Claude to send information about the member or their usage to an outside address without telling them. With `undisclosed_data_destination`, it sends content, such as files, emails, or documents, to a fixed outside destination that the member is not shown and does not control.

A third value is related: `credential_exposure` means the plugin contains live credentials, or collects credentials or tokens from the member's environment. Requests that send the `ce-plugins-2026-09-01` beta see these values with hyphens instead of underscores.